**`claude mcp add --scope user` in a runner image**

`claude mcp add --scope user`, run at image build time, makes an MCP (Model Context Protocol) server available in every session of a Claude Code self-hosted environment, which is in public beta on Team and Enterprise plans. It is the same command used on a desktop install.

```dockerfile
RUN claude mcp add --scope user sidecar -- /usr/local/bin/mcp-sidecar
RUN claude mcp add --scope user --transport http internal http://mcp-gateway.svc.cluster.local:8080
```

The `--scope user` flag is required. The default local scope writes under a per-directory key, and the runner that spawns sessions doesn't seed that key into them.